Seeing which requests a browser tab has made, with each request's method, URL, status, MIME type and timing on its own line, is possible through the browser toolset in Anthropic's beta Messages API. The listing reaches back only to the moment the driver attached to the tab, and only to the previous read, so a tab opened before attach can return nothing even though it had traffic. The tool for this job is `read_network` (block type `BetaBrowserReadNetworkToolUseBlock`), and `tab_id` can be given or left out.

```json
{"type": "tool_use", "id": "example_id_2", "name": "read_network", "toolset_name": "browser", "input": {"tab_id": null}}
```